Out of habit, the developer of a veterinary appointment assistant generates a key pair, stores the private half beside her server code, and writes a helper that signs a token saying "this request comes from my app." She plans to send it to `auth.claude.com`.

Claude Platform OAuth (beta, so behavior can change) expects that proof, called a client assertion, from a different signer. `auth.claude.com` uses a variation of the `private_key_jwt` method from RFC 7523 in which the app's identity provider issues and signs the JWT. The app does neither. The assertion's `iss` is the identity provider's issuer, and `auth.claude.com` checks the assertion against the keys registered for that issuer and against the app's settings.

She deletes the helper. Her back end now obtains a JWT from the identity provider and passes it as `client_assertion`.